**Who can use the IP Allowlist API?**

We have a Claude Enterprise organization, and a sister team's organization is managed through a cloud provider. I assumed both could script their IP allowlists the same way. Is that right?

**Answer:** Only yours qualifies. Anthropic's IP Allowlist API, which includes the Replace IP Allowlist endpoint (`POST /v1/organizations/ip_allowlist`), is in beta and is offered to two kinds of organization: Claude Enterprise and Claude Console. Organizations managed through a cloud provider can't use it, which rules out the sister team. Your Enterprise organization also has to be enabled for the beta and send the header `anthropic-beta: admin-ip-allowlist-2026-10-22`; otherwise the request returns `404`.